Before her startup borrows any code from a public demo, Ingrid, the engineering lead, has to record in the company's dependency notes what terms it is published under.

The code is the Long-Horizon Coding Agent Demo, in the GitHub repository anthropics/riv2025-long-horizon-coding-agent-demo, an agent system that builds full-stack applications from GitHub issues. It is licensed under Apache 2.0, as its README states under the License heading, so that is the entry Ingrid writes down.

Her notes should also record the repository's status. It was built for the AWS re:Invent 2025 demo, is archived, and is provided as-is, with no further updates, bug fixes or security patches. The README advises anyone adapting it to treat it as a starting point rather than a production-ready template.